**Q: Claude told our channel that Amplitude returned a 429 when I asked for a year of retention split by several properties. Is Claude Tag broken?**

HTTP 429 is a rate-limit error from Amplitude. Amplitude limits its REST APIs per project in two ways: a cap on concurrent requests, and an hourly budget in which a query costs more when it spans more days or more segments. A year of data with several breakdowns is an expensive query. The queries Claude Tag sends through an API key also draw on the same budget as the project's other API clients, so other tools may have used part of it.

To get an answer, narrow the date range, drop a group-by, or ask again later. Amplitude's Dashboard REST API documentation lists the current limits.